**How do I create a deployment in Claude's beta Deployments API, and how do I see the ones I already have?**

Both operations use the same path, `/v1/deployments`, and the HTTP method decides which one happens. Sending a POST to it creates a deployment, while sending a GET to it returns a list of deployments. These endpoints are part of the beta Deployments API in the Claude API, whose types carry the `BetaManagedAgents` prefix because they belong to Managed Agents.

```
POST /v1/deployments    (Create Deployment)
GET  /v1/deployments    (List Deployments)
```

Neither call takes a deployment ID in its path. Operations on one particular deployment add `{deployment_id}` after `/v1/deployments`.